**Capping automatic resumes at client creation**

To have paused Claude turns continued without handling resumption tokens by hand, configure the Anthropic SDK client at creation with a helper and a per-turn limit on resuming requests. Rust calls it `beta_max_resumes()`, Go `betaresumption.WithResumes()` and Java `BetaAutoResumeInterceptor`. In C# the name is `BetaAutoResumeHandler`, in TypeScript `betaAutoResumeMiddleware()` and in Python `BetaAutoResumeMiddleware`. All of them automate Resumable Messages, the beta Claude API feature that lets one turn span several requests.